**The cache effect of switching tools off midway**

Imagine a long Messages API conversation that uses prompt caching. Claude decides for itself about tool calls over several turns, and then the application blocks tools for a final summary request by moving from `auto` to `none`. That last request can no longer use the cached messages, although the system prompt and the tool definitions remain in the cache. The cause is the changed value of the `tool_choice` parameter between requests.